WSL and SSH sessions in the Claude Desktop app are two places where a Claude Code mod may do nothing. A mod is a plugin whose event handlers, called hooks, change how Claude Code looks and behaves. In a WSL session, plugins aren't available, so no hooks run and nothing is drawn. In an SSH session, a mod installed only on your computer doesn't run or draw either, because Desktop doesn't copy its hooks to the remote machine.